**A claude.ai-set pin and the newest version before a save**

A claude.ai-set pin is one whose version was last fixed in claude.ai. On such a Claude Enterprise plugin, the fate of a version an administrator saves there hinges on what was newest just before. If that was the served version or a waiting version (one held for its content scan), the save might become the served version with nobody choosing it, while `served_version_pinned` remains `true`. If it was any other version, for instance a Plugins API upload not yet served, the save is stored until someone chooses it.